Multiagent orchestration turns a single Claude Managed Agents session into one where several agents contribute. The session's agent can delegate work to other agents in two forms, as subagents or in workflows, and it can also consult an advisor model. Every agent in such a session does its work in a session thread. You have four operations on a session thread: list, stream, interrupt and archive.